**New to Claude Pro here. In simple terms, what does Anthropic do with my location, and can I say no?**

There are two separate uses in Anthropic's consumer products such as Claude Free, Pro and Max, and you can refuse only one of them. The first is optional collection for product features: features that work better with location, web search for example, may draw on it, and you can switch this off. The second is mandatory collection for platform security and anti-abuse, which Anthropic uses to enforce its terms, stop abuse and show you regionally available features. No setting turns the second use off.